# How to return tool results on a self-hosted Managed Agents environment

These steps apply to Claude Managed Agents (beta, Claude API) sessions that run on a `self_hosted` environment. There, sandbox-routed tools are executed by your client instead of the server, and you report each agent-toolset result with a `user.tool_result` event. That event is not valid on any other kind of environment.

**1. Find the pending call.** Each call is an `agent.tool_use` event. Its id appears in `stop_reason.event_ids` of the most recent `session.status_idle` event. The exception is a session with `async_tools` enabled, which may never go idle. For such a session, watch for `agent.tool_use` events directly and do not rely on session status.

**2. Check permission.** Execute the call only when its `evaluated_permission` is `allow`, or once a `user.tool_confirmation` has allowed it. This Python helper works on the call as parsed JSON, where `confirmed_ids` is your own set of calls that a confirmation has allowed:

```python
def may_run(call, confirmed_ids):
    return (call.get("evaluated_permission") == "allow"
            or call["id"] in confirmed_ids)
```

**3. Run it once.** Several idle events can list the same id, so remember which calls you have already executed.

**4. Build the result.** Set `type` to `user.tool_result` and set `tool_use_id` to the id of the `agent.tool_use` event you are answering. The following fields are optional:

- `content`, an array whose entries can be text, image, document or search result blocks
- `is_error`, a boolean or null
- `session_thread_id`, a string or null

The result events of a session can be read back with `GET /v1/sessions/{session_id}/events?types[]=user.tool_result`.